**`environment-variables.md` in the Rivet SDK skill**

`environment-variables.md` is the file in which the Rivet SDK skill, part of the partner-built Zoom plugin for Claude, standardizes environment variable names for Zoom Rivet. The skill does so because it found the naming inconsistent across the Rivet sample repositories. The examples of that inconsistency which it cites are `StS_*` names, `WEBHOOK_SECRET_TOKEN` and per-module keys.